**Q: How do I set `bg-title-bar` in my Claude Code colors mod? And will the window's title bar show exactly my hex value?**

Add these lines to `register.js` right after the `makeColors` call, where `theme` comes from `const { theme } = makeColors({...})`:

```javascript
Object.assign(theme.inputs.light, { 'bg-title-bar': '#1d5fd1' })
Object.assign(theme.inputs.dark, { 'bg-title-bar': '#7fb0ff' })
```

Start a new local session in the Desktop app's Code tab, then open it in its own window. Expect a faint blue and not the full hex value, because the app uses only a little of the color. This requires Claude Desktop v19.28495.1 or later, or v19.56994.1 or later with a third-party provider.